**Q: What do I need before using the Legistry connector with Claude?**

You need an account with Legistry, and that account must contain at least one company (Gesellschaft). An account with no company in it does not meet the requirement. The listing in the Claude marketplace states the condition in one sentence: "Voraussetzung ist ein Konto bei Legistry mit mindestens einer Gesellschaft." Legistry describes itself as handling formation, bookkeeping and taxes for corporations in Germany, and the connector lets Claude work with the data of your GmbH or UG held there, limited to the companies you have access to.